Lena, a freelance code auditor, uses a Claude Agent SDK agent to analyze client codebases in Docker. To be sure nothing gets altered, she has been copying each repository before a run and comparing it afterwards. Container options make that unnecessary:

```bash
docker run \
  --read-only \
  --tmpfs /tmp:rw,noexec,nosuid,size=100m \
  -v /path/to/code:/workspace:ro \
  agent-image
```

The `:ro` mount makes the code read-only, so the agent can analyze it but not modify it. `--read-only` makes the container's root filesystem immutable, which prevents the agent from persisting changes. `--tmpfs /tmp:...` supplies a writable temporary directory that is cleared when the container stops. These options are part of a hardened configuration for Claude Code containers too. When choosing what to mount, Lena should avoid sensitive host directories like `~/.ssh`, `~/.aws` or `~/.config`.